A bank's support inbox receives thousands of messages a day, and the developer sorting them has written keyword rules that keep failing. "My card got swallowed by the machine" and "the ATM kept my debit card" describe one problem but share almost no words. The team also wants to notice messages unlike anything seen before.

Both jobs call for text embeddings, which are numerical representations of text that make semantic similarity measurable. Because the comparison concerns meaning, the two card complaints can be matched without a rule for every phrasing. Search, recommendations, and anomaly detection are all tasks that embeddings serve, so one technique can find related tickets, suggest help articles, and flag unusual messages.

Anthropic has no embedding model of its own. A team building on Claude Platform gets embeddings from an outside provider, such as Voyage AI by MongoDB, after assessing several vendors against its use case.